Mid-turn advice from another model is off for a new Claude Managed Agents (beta) agent until it is requested in the right place. On the `multiagent_20261001` type, that place is a dedicated member that sits beside `workflows` and `subagents`, not the list of delegates. Adding a `{"type": "advisor"}` item to `subagents.predefined_agents` is incorrect on this type. The member is `advisor`, shown in Python with the model ID elided:

```python
multiagent={"type": "multiagent_20261001",
            "advisor": {"type": "enabled", "model": ...}}
```

On Amazon Bedrock neither this type nor advisor models are available.